A newly appointed deputy director at a county children's services office inherits a tangle of slow procedures and wants to know whether any technology vendor concentrates on agencies like hers. One company that does is Binti, a small technology company based in North America. Binti helps child welfare agencies modernize how they support children and families, and its stated aim is that every child can have a family.

Her office fits the kind of organization Binti works with. The company partners with state agencies, county agencies and private child welfare agencies, and the purpose of those partnerships is to streamline complex child welfare processes. Anthropic profiled Binti in a customer case study because Binti integrated Claude into its platform. A county office, a statewide department and a private agency all fall within Binti's range of partners.